# Review of a rollout plan: Claude Desktop PKG over an earlier Mac install

An IT team running Claude Desktop in a third-party (3P) deployment submitted this plan for installing the macOS `.pkg` over the app already on its Macs:

> A. Use the `.pkg` we saved some time ago.
> B. Rebuild it as our own installer package.
> C. Push it through MDM in the middle of the day, whether or not the app is open.
> D. Mark a Mac as done when the install reports success.

**Comment on A.** A saved package may be older than what the Macs have now. macOS doesn't change an app that is newer than the `.pkg` being installed, so the package must match or exceed the installed version. Check what the `.pkg` download link serves, and wait until that version is both 7.37095.0 or later and at least as new as the app on the Mac.

**Comment on B.** Remove this step. The Claude Desktop `.pkg` is to be deployed with your MDM (mobile device management) system without repackaging.

**Comment on C.** MDM is the right channel, but the timing needs to change: deploy while Claude Desktop isn't running. When an install lands on a Mac with the app open, new windows and some features may fail until the person quits and reopens it, or clicks **Relaunch to update** where it shows.

**Comment on D.** A success report isn't enough evidence. When the `.pkg` is older than the installed app, macOS reports success even though it left the app as it was. The version comparison made before deployment is what rules out this case.